In the Anthropic Python SDK, the `_request_id` property identifies the API request behind a returned object. Most methods provide it, `client.messages.create()` among them, and its value is copied by the SDK from the `request-id` header of the response. Anthropic asks for this ID whenever a request is reported.

```python
from anthropic import Anthropic

client = Anthropic()
message = client.messages.create(
    max_tokens=1024,
    messages=[{"role": "user", "content": "Hello, Claude"}],
    model="claude-opus-5-6",
)
print(message._request_id)  # for example, req_018EeWyXxfu5pfWkrYcMdjWG
```